**Q: Is there a preview of what a Claude Code plugin adds? I'm new and don't want surprises.**

Yes. Start a Claude Code session, run `/plugin`, and select the plugin. Its details pane has a **Will install** section that lists the commands, agents, skills, hooks, and MCP and LSP servers the plugin brings.

Treat that list as an inventory with a gap in it. A hook is a shell command that runs at a point in Claude Code's lifecycle, such as before or after a tool call, and **Will install** tells you only that a hook is present. The command behind it isn't displayed. To see what actually executes, open `hooks/hooks.json` in the plugin's directory.